Billing for a piece of Claude's reasoning switches from output to input while a single turn is still running. When Claude generates the reasoning, it is output and counts toward that request's `max_tokens`. When the turn continues with another Claude API request, the same reasoning is input and no longer touches `max_tokens`. It takes context window space at both stages. The dividing line is whether the thinking comes from the current request or from an earlier request of the turn in progress.